**Q: I annotated all my organization listing helpers with `SyncPageCursor`, figuring the beta list calls share one page type. Is that safe?**

A: Not for all of them. The Anthropic Python SDK uses two page types across these beta `list` methods. `client.beta.organization.api_keys.list` returns `SyncPage[BetaAPIKey]`, and `client.beta.organization.invites.list` returns `SyncPage[BetaOrganizationInvite]`, so those two helpers need `SyncPage`.

Your `SyncPageCursor` annotation is right for the following resources:

- `client.beta.organization.external_keys`
- `client.beta.organization.federation.issuers`
- `client.beta.organization.federation.rules`
- `client.beta.organization.federation.rules.workspaces`
- `client.beta.organization.service_accounts`
- `client.beta.compliance.review.notices`

For example, listing service accounts returns `SyncPageCursor[BetaServiceAccount]`, and listing compliance review notices returns `SyncPageCursor[BetaComplianceReviewNotice]`.